**What changes when a maintenance system goes live**

A maintenance planner's plant has been feeding breakdown history in as exported files. The maintenance software has now been connected directly, and he wants to know which parts of the stored setup will be edited to reflect that.

In the Claude for Manufacturing plugin, the setup is the config profile, and the contract in the onboarding skill's `config-profile.md` limits a reconfigure for a newly connected system to three places: the connector lines, that system's line under `### Systems`, and the source clock table. Unrelated configuration is never wiped.

```markdown
- **Connectors live:** Microsoft 365, Oracle NetSuite
- **Connectors not live:** Autodesk Fusion
```

```markdown
- **CMMS:** Limble CMMS - file - connector options reviewed 2026-09-08
```

CMMS is the maintenance system category. Limble CMMS is not one of the four supported systems, so its state is `file` until `custom-connector` has connected it, and `live (custom)` afterwards.